**Q: Hi, first time pulling Claude API usage from code. My response seems to end before my date range does. Did I lose data?**

Probably not: the Admin API's `usage_report/messages` endpoint splits its results into pages. Look at two fields in the JSON response. `has_more` tells you whether further data exists, and `next_page` holds the value that retrieves it. Repeat the request with that value as the `page` query parameter and leave every other parameter, such as the dates and `bucket_width`, as it was. In Python, where `url` is the endpoint, `headers` carries your Admin API key, `params` is the first query and `response` is its parsed JSON:

```python
if response.get("has_more", False) and response.get("next_page"):
    current_params = params.copy()
    current_params["page"] = response["next_page"]
    response = requests.get(url, headers=headers,
                            params=current_params, timeout=30).json()
```

Keep going until `has_more` comes back false.